Marcus, a security engineer at a publishing company, blocked Claude Code's WebFetch tool and assumed Claude could no longer contact outside hosts. Then he realized a script run from the shell could still open a connection. A permission rule works at the tool level, so denying WebFetch says nothing about where a shell command connects.

Claude Code's `sandbox` setting covers that gap. Inside the sandbox a shell command has no direct route out, and each connection is checked against `allowedDomains`:

```json
{
  "sandbox": {
    "enabled": true,
    "network": {
      "allowedDomains": ["git.internal.example.com", "registry.npmjs.org"],
      "allowManagedDomainsOnly": true
    }
  }
}
```

Marcus places this in managed settings. By itself `allowedDomains` only skips the approval prompt for listed hosts, so he adds `allowManagedDomainsOnly` to refuse all others. The sandbox covers only shell commands Claude runs, not hooks or local MCP servers.